**Q: What does a request to Claude's scRNA-qc skill look like in practice?**

Anthropic's Claude for Life Science Teams page gives this example prompt, which asks the scRNA-qc skill for quality control (QC) and filtering on a raw feature matrix file:

```
Use the scRNA-qc skill to perform QC and filtering on my raw_feature_matrix.h5 file. Apply standard filtering thresholds: min 200 genes per cell, max 6,000 genes per cell, max 15% mitochondrial content. Generate an HTML QC report with UMAP visualization, filtered h5ad file, and metrics CSV showing cells retained vs filtered.
```

The prompt names the `.h5` input and sets thresholds for minimum genes per cell, maximum genes per cell and maximum mitochondrial content. It requests three outputs: an HTML QC report with a UMAP visualization, a filtered h5ad file, and a metrics CSV of cells retained versus filtered.